**Unexpected prompts for bundled tools with no policy entry**

A GitHub tool called in a Code session of Claude Desktop on 3P (third-party deployments), or in a scheduled task's run in the Code tab, prompts the user even when the safety classifier would otherwise decide. So does any of a set of eleven Microsoft 365 tools, and, from version 20.12914.0, any tool that the user has switched to **Always ask**. These prompts appear when no `toolPolicy` entry covers the built-in tool, and they are the exceptions to the no-prompt behavior of Auto mode.